What helps a ticket sorter most? A developer at a smart-lighting maker has spent a week polishing category descriptions for a Claude API classifier on `claude-haiku-5-5` and wants to know where to put effort next.

Providing examples is the most effective way to improve performance, so labeled sample tickets deserve the attention. Two situations put strain on a single prompt, though. As the number of classes grows, the number of required examples grows too, which can make the prompt unwieldy. And when requests are highly variable, including enough examples in one prompt can be hard. If the lighting maker reaches 20+ intent categories, a hierarchy of classifiers is an alternative. If the trouble is variety, a vector database can retrieve the most relevant examples for each ticket by similarity search.